Anthropic's data team acknowledges that some of the processes it uses for self-service analytics with Claude may be overkill elsewhere. Its June 2026 examples are a company that doesn't produce much data, one with only a few consumers of the output, and one whose data model is likely to remain simple. The team adds that builders of a system for data scientists, who can recognize an incorrect answer, may be more tolerant of errors than those serving an audience unfamiliar with the underlying data model.